**How Money Forward decided which AI tools to roll out**

Strong feedback from a small trial group was the condition an AI tool had to meet before Money Forward rolled it out to engineers. For every trial, a public channel was created so that participants could trade opinions and describe their usage. Anthropic's Claude Code case study places this disciplined process inside an initiative whose mission was a productivity boost for every engineer: Money Forward Engineering Productivity AI Research, abbreviated MEPAR.